**Keeping a small meeting from accepting an MCP proposal**

A thinly attended meeting cannot by itself accept a Model Context Protocol (MCP) proposal, because the majority is counted against all eligible Core Maintainers. The downside is that sufficient participation must arrive ahead of each deadline. To make that achievable for people in other time zones or absent from the meeting, voting stays open for seven days, a period the primary release manager may shorten for emergency hard-freeze votes. These voting rules are explained in SEP-3398 (Release Cycle Updates), accepted 2026-10-14.